**Worked Example: Matching a Media Cleanup to Cloudinary Connector Tools**

Suppose a designer who uses the Cloudinary connector for Claude wants to add a new banner image, tidy some folders and clear out an old banner. The connector's Claude marketplace listing says that its MCP servers let users upload, manage, transform, and analyze their media assets, meaning items such as images and videos. The listing supplies tool names without descriptions, so the matches below go by name.

1. **Prepare the folders.** The name that fits a new folder is `create-folder`. To check first whether a suitable one exists, there is `search-folders`. The other two folder tools, `move-folder` and `delete-folder`, fit the rest of the tidying.
2. **Bring in the banner.** The tool named for this step is `upload-asset`.
3. **Check and adjust it.** The designer can turn to `get-asset-details` to look at the asset and `asset-update` to change it. A separate tool, `asset-public_id-rename`, is named for renaming an asset's `public_id`. Its name mixes hyphens with one underscore.
4. **Keep a copy of the old banner.** Three tools concern getting material out: `download-asset`, `download-asset-backup` and `generate-archive`. For a single image, `download-asset` is the closest name.
5. **Remove the old banner.** The connector has `delete-asset` for this. It also lists `delete-derived-assets` as a distinct tool, named for derived assets.

This one cleanup touches 13 tool names: four for folders, six for assets, and three for downloads and archives.